**Decision guide: does the Rome2Rio plugin fit a travel question?**

The Claude marketplace listing for Rome2Rio, a plugin for working out how to travel from one place to another, names three uses. A traveller can check a question against them.

1. *Is the question which kind of transport to take?* The listing names comparing transport modes as a use.
2. *Does the trip have many parts?* Mapping a complex itinerary is the second use it names.
3. *Does the choice have to be made while travelling?* Making on-the-go decisions is the third.

In all three cases, the listing says, Rome2Rio makes it easy to understand the options and choose the best way to get there.

The next check is whether the needed information is promised outright or only conditionally. The listing says that users will get clear, door-to-door route options with travel times, connections and estimated prices. Schedules and ticket details carry a condition: Rome2Rio shows them "when available". A traveller whose decision depends on a timetable should therefore allow for trips where none is shown. A traveller working to a budget should treat the prices as estimates, since that is how the listing describes them.

Two tools come with the plugin. One is named `get-routes` and the other `get-schedules`.